**Adding and removing skill versions on Claude Platform on AWS**

*Our CI role has `CreateSkill` and `DeleteSkill`. That should let it push new skill versions and prune old ones, correct?*

Neither action applies to versions. Claude Platform on AWS maps both version writes to `aws-external-anthropic:UpdateSkill`:

- `POST /v1/skills/{id}/versions` creates a version.
- `DELETE /v1/skills/{id}/versions/{version}` deletes a version.

`CreateSkill` authorizes `POST /v1/skills`, which makes a new skill, and `DeleteSkill` authorizes `DELETE /v1/skills/{id}`, which removes the skill itself. Your CI role needs `UpdateSkill` for the job you describe. Since one action covers both routes, a role that can publish versions can also delete them, and denying `DeleteSkill` alone does not block version deletion.